`Requests sent from a sandbox with restricted network access` opens the message of a Claude API 400 error that can appear in a Claude Code session behind the self-hosted Agent Proxy. One cause is a program in the session that calls the Claude API with its own API key and uses web fetch, URL sources, or MCP servers. Allowing the key's organization through the proxy does not enable those three features. The fix for this cause is to run the program outside the session.